Writing Skills, a Claude marketplace plugin of writing-style skills for AI agents, has a listing that counts 9 measurable frameworks among its 16 skills. The listing names five of those frameworks: plain language, ASD-STE100, AP journalism, GOV.UK and Orwell's rules. The plugin's other 7 skills are character voices, a separate group from the frameworks.